Page coverage of 60-80%, with little white space, is the layout target for a DOCX initiation report, and no page is allowed to be text alone or visuals alone, since each needs text plus a chart or table. A professional business report template, headers and footers with page numbers, and consistent fonts such as Calibri or Arial complete the look. These are the Professional Formatting items of the Quality Control Checklist for Initiation Reports in Anthropic's initiating-coverage skill (anthropics/financial-services repository).